Priya builds a storyboarding app for small film crews, and her users keep asking to turn a written scene into a short clip, a still frame or a scratch audio track. She works with Claude and wants help wiring that kind of generation into her product.

Runway Dev is a plugin listed in the Claude marketplace for this job. Its listing says that it "helps you integrate video, image and audio generation into your apps through Runway’s API, with models from Runway and other providers." All three media types that Priya's users request are covered, and the models on offer are not limited to Runway's own.

To start, she opens the Runway Dev listing at claude.com/marketplace/plugins/runway-dev-connector and selects "Add to Claude". She also needs a Runway Dev account to access project resources, and the generation itself runs through the Runway API in her application.